A developer watching a custom coding agent might see correct results arrive through a long run of turns that each hold a single tool call, although the calls do not depend on one another. With Claude Fable 5.1 on the Claude API, this can happen in coding and computer-use loops, bash-and-editor harnesses included, when the follow-up calls are only implied by the task and nobody asked for them explicitly. The answers are no worse for it, but the application pays for every surplus turn in tokens, one more round trip and elapsed time.